A developer running `claude-haiku-5-5`, `claude-sonnet-5-6` or `claude-sonnet-5-5` can work out the cost of a declined request with the same rules as one running `claude-opus-5-6`, `claude-opus-5-5` or `claude-opus-5`. Those rules also cover the Mythos models `claude-mythos-5-2`, `claude-mythos-5-1` and `claude-mythos-5`, along with the Fable models `claude-fable-5-2`, `claude-fable-5-1` and `claude-fable-5`. All twelve are listed as supported models for refusals and fallback pricing on Claude Platform.